While inspecting traffic from a chess-lesson app, a developer notices that the HTTP library turned a list of three experimental feature names into three header lines with the same name. He wonders whether two of them are being dropped.

Against the Claude API they aren't. It reads every `anthropic-beta` header, the header that opts a request into betas, so this:

```http
anthropic-beta: feature1
anthropic-beta: feature2
anthropic-beta: feature3
```

has the same effect as this:

```http
anthropic-beta: feature1,feature2,feature3
```

The worry is justified on Claude Models on Google Cloud (Google managed). That platform reads only one `anthropic-beta` header and ignores the rest, so betas named in the other lines don't take effect. If the app ever sends requests there, it has to join the names with commas in a single header, a form that the Claude API accepts too.